**Why some designs are missing from the numbers**

If users on a Claude Team or Enterprise plan create designs in chat conversations or from the Artifacts tab, an admin won't find that work in the design usage figures. Those figures, the Claude Design analytics, are limited to activity at claude.ai/design. An admin looking for an audit log of that standalone app won't find one either, because standalone Claude Design has no audit log support.